Lena supports a meeting tool for a community theatre's online rehearsals. The director wants to see how much time the small groups have left, and Lena wants a logged reason whenever the groups fail to open.

Both pieces of information come through `IBOAdminEvent`, the listener for the Admin role in the Zoom Windows Meeting SDK. Apart from help requests, it has two more callbacks in the Zoom plugin's breakout rooms example. `onStartBOError` receives a `BOControllerError` code when starting breakout rooms goes wrong. `onBOEndTimerUpdated` reports the seconds remaining on the breakout room timer in `remaining`, together with a bool named `isTimesUpNotice`.

```cpp
void onStartBOError(BOControllerError errCode) override {
    std::cerr << "[BO] Start error: " << errCode << std::endl;
}

void onBOEndTimerUpdated(int remaining, bool isTimesUpNotice) override {
    std::cout << "[BO] Timer: " << remaining << " seconds remaining" << std::endl;
}
```